A team lead notices that his developers have an AI assistant open most of the day, yet they rarely hand off a task and walk away. He wonders whether his team is unusual. Research from Anthropic's Societal Impacts team found the same gap. As cited in Anthropic's January 21, 2026 article "Eight trends defining how software gets built in 2026," developers used AI in roughly 60% of their work, but they reported being able to "fully delegate" only 0-20% of tasks. The two figures measure different things: the first is how much work involves AI at all, and the second is the share of tasks that developers said they could hand over completely. The delegation figure is self-reported by developers. His team's pattern of heavy use and little full handoff fits those findings.